**My model doesn't write notes between tool calls**

*Agent UI on the Claude API. No progress notes from the model we use. Alternatives?*

Render a status line yourself. Only some models write short progress notes between tool calls, which the `display` field on the thinking configuration can stream. Your application can fill the same gap without depending on that field: show a line naming the tool the agent is currently running, and update it as the agent moves to the next tool. A data agent might display "Running query_database", for example, if that is your tool's name. The status line makes the wait feel shorter rather than speeding up the task, so measure it on the time until the user first sees anything.